**Q: When Claude cites my document, is the snippet it gives me a summary in its own words? I'd like to show users the real wording.**

It isn't a summary. In a citation from Claude's citations feature, the `cited_text` field holds the exact text that Claude is referencing from the document you provided. That makes it the field to display when you want users to read the original wording behind a claim. To receive it, enable citations on the document block by adding a `title` and `"citations": { "enabled": True }`. For a PDF, `cited_text` arrives together with `document_index`, `document_title`, `start_page_number` and `end_page_number`, so you can show the quotation along with the document name and pages it came from.